Roles control what the console on a self-hosted Claude Managed Agents server shows, just as they do in the API. Administrators see everything on the server. People with the `developer` or `user` role see every environment. For agents, sessions, vaults, memory stores, and skills, those two roles see only what they created under their own sign-in.